**Keys for moving around the `/workflows` progress view in Claude Code?**

The progress view of a dynamic workflow (a script that orchestrates many subagents) shows each phase with its agent counts, and you navigate it from the keyboard:

- `↑` / `↓` select a phase or an agent.
- `Enter` or `→` drills into the selected phase, and from there into an agent's detail.
- `Esc` or `←` backs out one level.
- `j` / `k` scroll inside the agent detail when it overflows.
- `f` filters the agent list of the selected phase by status, and pressing it again cycles the filter.

You don't need to memorize these, since the view's footer lists the key for each action.